`thinking.type: "enabled"` is the setting that Claude Haiku 4.5 uses for thinking. It selects manual extended thinking, the mode that works with `budget_tokens`. Adaptive thinking, in which the model decides for itself how much to think, is not the mode of Claude Haiku 4.5. The effort parameter, which steers adaptive thinking, is also unsupported on this model, and so Claude Haiku 4.5 has no default effort value on the Claude API.